Someone working on a Windows computer can access Claude Desktop, but cannot currently call up Claude from other apps the way a Mac user does by double-tapping Option, nor dictate through the Caps Lock voice shortcut. Those capabilities belong to quick entry, which is at present offered only to people who run Claude Desktop on macOS. On a Mac it is open to all Claude users, including those on the Free plan, with macOS 12 or later (macOS 14 or later for voice dictation).